To cut wasted calls, a developer at a tutoring marketplace wants her labeling job to skip claude.ai projects that are locked to particular laptops. She looks for a flag to filter on before the job starts.

The lock she means is trusted-device protection. It is available for projects in claude.ai's new projects experience, and it lets people use a project only on a device that they registered as trusted. No API shows which projects are protected, so there is nothing to filter on.

Her job meets these projects only when it asks for their tags through the project tag endpoints (beta, header `ce-project-tags-2026-10-09`). An Admin API key isn't tied to a device, so the request returns `404`, the same error as for a deleted project. The job can log those IDs for a person to check.